**Valid Plugin ID, target `organization`, and the Claude Plugins API DELETE on `installation_settings` still gives 404. Why?**

The target probably has nothing to remove. The Remove Plugin Installation Setting endpoint (`DELETE /v1/organizations/plugins/{plugin_id}/installation_settings/{target}`) answers 404 whenever the target holds no setting of its own. A Plugin that already inherits its marketplace's default installation setting is the typical example: it holds no `organization` setting, so a request to remove one finds nothing. The same applies to an RBAC Group, named by its `rbac_group_` ID, that has no setting of its own for the Plugin. Check ownership too, because a member-owned Plugin also produces a 404 from this endpoint. All of this concerns Claude Enterprise organizations, the only ones with access to the Plugins API.